At 1,000-1,400 words, management bios are the longest piece of Task 1 research carried unchanged into a report made with Anthropic's initiating-coverage skill. Company description, company history and industry overview each run 800-1,200 words. Products & services and competitive landscape take 700-1,000 each, risk assessment 600-900, and both customers & GTM (go-to-market) and TAM (total addressable market) analysis 500-700. Copying all nine verbatim is an instruction of Task 5, the skill's Report Assembly stage.